**Choosing the right device to test sign-in**

A developer at a game studio has connected a build-status service to Claude, and the studio's single sign-on page is available only on the corporate network. He tries the first login from a home laptop that is off that network, and the page never loads.

His service is an MCP server reached through an MCP tunnel in Claude Enterprise, where OAuth sign-in must be verified on a device that can reach the authorization endpoint. That endpoint is the sign-in URL, such as `https://sso.example.corp/authorize`. The member's browser calls it, so it must be public or on a corporate network that the device is on. The tunnel can't carry this call, because a tunnel hostname accepts connections only from Claude.

He should switch to a device on the corporate network, connect the connector from his own connector settings in claude.ai, sign in, and approve access.